A general manager named Paul is trying an AI-assisted quoting process at his contract shop and has to tell the owners, next quarter, whether it helped. He asks which numbers he should be watching.

The quote-build skill in the Claude for Manufacturing plugin names three metrics for itself: quote turnaround, hit rate and the unbid book. The skill describes quoting as skilled, slow, expert work, because every make-to-order job is priced fresh, and says the estimator is usually the bottleneck. Paul can track those three named measures around the skill, whose chain position is the final step of Chain 1, RFQ to quote. The plugin is a reference implementation provided as is, without warranty.